Catching an overbilling requires a purchase order that someone can still find when the vendor's bill arrives. The check is a three-way match of ordered, delivered and billed, and the `ap-processor` skill runs it on approved orders placed in the ledger when QuickBooks or NetSuite is connected. Without either connection, the orders stay as files and the owner is told that those files serve as the matching record. Claude handles the handoff this way under the inventory-planner skill in Anthropic's Small Business plugin.